**Q: My reading of the canva-creator example is that staged posts go live on their own, but the owner can still pull one beforehand. Correct?**

Correct. At the end of the canva-creator skill's worked example, in Anthropic's small-business plugin, Claude sends the boutique owner a final message that begins "Your campaign is staged in HubSpot:" and gives the campaign link. The message continues: "Posts will publish automatically on schedule. You can cancel or edit any post in HubSpot before it goes out." Publishing therefore happens at the scheduled times, and the window for cancelling or editing a post lasts until that post goes out. Claude closes by asking, "Anything to change before we're done?", which gives the owner one more chance to request changes.